The test-server check for connector sign-up with Claude (beta) should move through these stages:

1. Your **Continue with Claude** page, if you built one
2. Sign-in with the test Claude account
3. Claude's approval page
4. Your sign-up steps, if you have them
5. Your permission screen
6. A return to Claude with the connector connected

Verify that your privacy policy and terms appeared before the account was created. When you finish, remove the custom connector that you added for the test server.